A presentation specialist inherits a slide where the numbers drift sideways from row to row and thin vertical characters sit between the values. She suspects that it was never a proper table. The PowerPoint XML Reference in the pitch-deck skill of anthropics/financial-services gives a list of failure indicators, which mean that text was created rather than a table:

- `|` characters visible between values
- Columns misalign when content length varies
- Tab characters (`\t`) used for spacing
- Multiple text boxes arranged to look like a table

Her slide shows the first two. The last two are worth checking as well, by looking for tabs between values and for separate text boxes laid out in a grid.

The reference says there is no acceptable use case for pipe- or tab-separated tabular data in a pitch deck, and it directs that new tables be created with the python-pptx library.